Do you load images onto your Kubernetes nodes in advance? Then an upgrade of self-hosted Claude Managed Agents from 0.16.0 or earlier leaves sandboxes unable to start unless you change one value. Open each sandbox values file that you have, `cma-values.yaml` being a typical example, and give `image.pullPolicy` the value `IfNotPresent`.